`invalid_token` and `verification_unavailable` are two rejection reasons in the authorization log of the Claude Tag gateway sample (anthropics/claude-tag-wif-gateway-sample). The first is recorded when a token is missing, malformed or fails verification. No subject is logged with it, because an unverified token's claims cannot be trusted. The second, `verification_unavailable`, is recorded when the issuer's key set could not be fetched, in which case the gateway's response was 503.